**Where do I review permission rules in the Claude Code VS Code extension?**

*I want to see the rules I've accumulated and delete a few, ideally without leaving the editor.*

Open the Permission rules dialog, which Claude Code 2.1.269 added to the VS Code extension on September 11, 2026. It lists your permission rules and lets you add or remove them in user, project and local settings, so it can handle the cleanup you have in mind for rules stored at those levels.

Some rules can't be changed from the dialog. Startup-option rules, session-only rules and managed rules all stay read-only, so a rule of one of those three types won't be removable there.